Section 5.3 Lifestyle Considerations of the NIH-FDA Phase 2/3 clinical trial protocol template covers more than diet and activity limits. It also instructs the protocol writer to "Describe what action will be taken if prohibited medications, treatments or procedures are indicated for care (e.g., early withdrawal)." Early withdrawal is given as an example of such an action. The clinical-trial-protocol skill in Anthropic's anthropics/healthcare GitHub repository includes this template.